**`gcpAuthRefresh` in Claude Code**

`gcpAuthRefresh` holds a shell command line, as a string, that Claude Code runs to refresh Application Default Credentials for a Google Cloud provider such as Google Cloud's Agent Platform. The command runs when Claude Code finds that the credentials have expired or can't be loaded. The key can go in any settings file: user, project, local, or managed. It is unset by default, which leaves refreshing to the user.

```json
{
  "gcpAuthRefresh": "gcloud auth application-default login"
}
```